**Raw audio format in the Zoom Meeting SDK for Windows**

Raw audio from the Zoom Meeting SDK for Windows is PCM, raw and uncompressed. The Windows reference in the partner-built Zoom plugin, found in Anthropic's knowledge-work-plugins repository, gives its bit depth as 16-bit and its byte order as little-endian. Audio comes either as mono, with 1 channel, or as stereo, with 2 channels. The sample rate is given as 32000 Hz, which the reference marks as typical.